**The prompt for a Cowork briefing**

A daily briefing prompt in Cowork, Claude's workspace for connected tools, should state how the briefing is structured and what counts as urgent. This example names its sources and lists its sections:

```
I need my morning briefing. Pull from Slack and Notion, and visit my team dashboard: https://metrics.acme-corp.com/ops-team
Structure it as:
- Urgent items from the dashboard (anything red or trending down)
- Slack threads where I'm mentioned — read the full threads for context
- Threads I'm not in but should probably know about based on my current tasks
- Tasks due this week and anything blocking them
```